Designing a table is easier with real rows in hand, so a database developer at a public aquarium wants a sample: everything that happened in the aquarium's Claude organization between 07:00 and 08:00 UTC on April 20, 2026.

One window-polling request to the Compliance API Activity Feed fetches that hour:

```bash
curl --fail-with-body -sS -G \
  "https://api.anthropic.com/v1/compliance/activities" \
  -H "x-api-key: $ANTHROPIC_COMPLIANCE_ACCESS_KEY" \
  -H "anthropic-version: 2026-10-21" \
  --data-urlencode "created_at.gte=2026-04-20T07:00:00Z" \
  --data-urlencode "created_at.lt=2026-04-20T08:00:00Z" \
  --data-urlencode "limit=5000"
```

With `-G`, cURL sends a GET and places the `--data-urlencode` values, URL-encoded, in the query string. The key needs the `read:compliance_activities` scope. `created_at.gte` is the lower bound, `created_at.lt` the upper bound, and 5,000 is the largest page size.

For a more recent sample, `created_at.lt` should be at least 1 minute in the past so that every activity in the window is already queryable. A response with `has_more: true` may have further pages.